**Comparison: `make deploy-infra` and `make reset`**

The onboarding guide for Anthropic's archived riv2025-long-horizon-coding-agent-demo repository, an autonomous coding agent shown at AWS re:Invent 2025, describes two make targets with very different jobs. One deploys the AWS infrastructure, and the other wipes the state that builds leave behind.

```bash
make deploy-infra
make reset
```

| | `make deploy-infra` | `make reset` |
|---|---|---|
| Job | Deploys the AWS CDK stack | Resets everything |
| GitHub effects | None listed | Deletes the `agent-runtime` branch (local and remote) and all open `agent-building` issues |
| AWS effects | Passes the correct `vpcId` and `agentCoreRoleName` automatically | Deletes three SSM parameters, empties the S3 buckets, invalidates the CloudFront caches |

With the deploy target, the danger lies in bypassing it. The guide says to always use it, because `cdk deploy` run directly without context variables (the stack's deploy-time settings) creates a new VPC and attaches policies to the wrong role. The two values it fills in matter for this reason. `vpcId` names an existing VPC, and omitting it creates a new one, which the guide says not to do. `agentCoreRoleName` is mandatory and accepts only `claude-code-agentcore-role`.

With the reset target, the thing to check is what it deletes. The SSM parameters it removes are:

- `/claude-code/current-issue`
- `/claude-code/session-id`
- `/claude-code/infra/deploy-state`

Because the `agent-runtime` branch disappears from both the local clone and the remote, the guide warns against keeping anything important there.